Ravi runs a service that tags product listings, and his requests explicitly switch reasoning off. One model in his list does not support thinking at all, and he wonders whether sending that off switch to it is allowed.

The Claude platform's beta Models API reference covers this case. Thinking type `disabled` means thinking is turned off. The `disabled` entry in `BetaThinkingTypes` is false exactly when a request sending `disabled` gets a 400 from that model, and it is true on a model that does not support thinking. Ravi can therefore expect a true value for that model.

A true entry still leaves room for rejection on other grounds. A request sending `disabled` can fail because of, for example, an effort level the model does not allow with thinking off. If Ravi's request is rejected despite a true `disabled` entry, the effort setting is one thing to check.